**Q: I assumed we'd need a lot of groundwork in place before giving Claude Code a CLAUDE.md. What do we have to set up first?**

There are no prerequisites. CLAUDE.md, the file that gives Claude the project context a new joiner would need, requires only three things:

- a repo
- Claude Code installed
- one engineer who knows the codebase well

The engineer's knowledge matters because the file has to capture the right commands, the conventions that count, and the things Claude keeps getting wrong. With those three pieces available, you can start right away by running `/init` in the repo, which makes Claude generate a first version for that engineer to trim.